**Is there a non-streaming way to fetch message batch results?**

*Small batch, twelve requests, Claude PHP SDK. I'd prefer a plain `results()` call that hands me everything over iterating a stream.*

There isn't one. The Message Batches API in the Claude PHP SDK offers a single method for reading results, `$client->messages->batches->resultsStream($batch->id)`, and `results()` doesn't exist. If an array suits your code better, build it yourself while iterating:

```php
$byId = [];
foreach ($client->messages->batches->resultsStream($batch->id) as $entry) {
    $byId[$entry->customID] = $entry->result;
}
```

Keying on `$entry->customID`, the ID you gave each request, also handles the fact that results come back in any order. Run this once `retrieve($batch->id)` shows `processingStatus === 'ended'`.